The `-p <module>` option in `python -m pytest -p <module>` loads a module of your own first. That matters when `respx` or `pytest-httpx` has to mock Anthropic Python SDK requests, which travel over `httpx2`. Your module calls `httpx2.alias_httpx()`, making `import httpx` resolve to `httpx2` before those plugins import it. The same call in `conftest.py` is too late, because the plugins import `httpx` first.

```python
# alias_first.py
import httpx2

httpx2.alias_httpx()
```

```bash
python -m pytest -p alias_first
```